**Pairing session: replacing a sleeping tool with a video encoder (Claude Messages API, async tools, Python)**

Ines and Tom are adapting Anthropic's tutorial loop for async tools, which run slow work in the background on supported Claude models. They stop at the cleanup.

```python
def end_running_calls() -> None:
    unsent = take_finished(0)
    stopped_text = (
        "This tool call was stopped before it finished. Its outcome is unknown."
    )
    for tool_use_id in running:
        unsent.append(
            {
                "type": "tool_result",
                "tool_use_id": tool_use_id,
                "content": f"{packages[tool_use_id]}: {stopped_text}",
                "status": "failed",
            }
        )
    running.clear()
    packages.clear()
    stop.set()
    executor.shutdown(wait=False, cancel_futures=True)
    if unsent:
        add_results(unsent)


try:
    run_loop()
finally:
    end_running_calls()
```

**Tom:** Why collect anything while shutting down?

**Ines:** A call can finish just before the loop stops. `take_finished(0)` picks up those final results without waiting. Whatever remains in `running` never finished, so it gets a `failed` result that opens with the package name from `packages`.

**Tom:** And if a request blows up halfway?

**Ines:** That's what `finally` is for. Failed request, error during a wait, ordinary end: this function runs in each case.

**Tom:** Then the bookkeeping is emptied, `stop.set()` and the executor shutdown halt the work, and `add_results` writes to `messages` only when `unsent` holds something. Our encoder launches a separate process, though.

**Ines:** So we check that this function can still stop it, child processes included. We also give the encode its own time limit, so that every call ends.

**Tom:** The loop has limits already.

**Ines:** Two, and both are that program's choices: `MAX_WAIT_SECONDS = 600` for one wait and `MAX_IDLE_SECONDS = 1800` for after Claude ends its turn. We pick our own values, and the second has to exceed the time our slowest tool takes.